**A landing page that looks too basic**

Request a webpage from Claude Opus 5.6 with no guidance on finish, and the result tends to be simple. The same default applies to artifacts and 3D scenes. Asking for more changes that, especially for illustrations and graphics, provided the application can accept considerably longer requests and an output token increase of about 15–40 percent. The sentence that Anthropic tested is "Make visuals look better.", placed in the same `user` message as the request for the visual work.